# How to Handle One Specific Claude API Error Code with an SDK

An error code is a named reason that a Claude API error response can carry in `error.details.error_code`. With the latest SDK version, a single code can get its own branch.

**1. Identify the code.** The `ErrorDetails` type in the API reference holds the complete list. To see only the codes that one call can produce, read the doc comment of that SDK method, which names the class or constant for each.

**2. Find the class or constant.** It is named after the code. For `enforced_spend_limit_reached`, the code for the monthly spend cap, the names are:

| Language | Class or constant |
|---|---|
| Python | `anthropic.EnforcedSpendLimitReachedError` |
| TypeScript | `Anthropic.EnforcedSpendLimitReachedError` |
| Ruby | `Anthropic::EnforcedSpendLimitReachedError` |
| Java | `com.anthropic.models.EnforcedSpendLimitReachedException` |
| PHP | `Anthropic\EnforcedSpendLimitReachedException` |
| C# | `Anthropic.Models.AnthropicEnforcedSpendLimitReachedException` |
| Go | `anthropic.ErrorCodeEnforcedSpendLimitReached` |
| Rust | `ErrorCode::EnforcedSpendLimitReached` |

**3. Check the namespace.** The class for a different code might live somewhere other than the namespaces in this table. Searching the SDK's source code for the class name locates it.

**4. Place the branch above broader ones.** The Messages API delivers `enforced_spend_limit_reached` with a 429 status. In Python, `anthropic.RateLimitError` handles 429s, so listing it first would take the spend cap error away from its dedicated branch.

**5. Treat streams separately.** An error sent after streaming has begun is an error event, and its HTTP status is either the stream's 200 or absent. Neither a code's class nor a status branch catches it, so it needs a check on `error.type`, for example `overloaded_error`.